An employment lawyer who brings claims for workers wants draft letters that press a claim, and he would be poorly served by a tool that treats every letter as something arriving in his inbox. The `/cold-start-interview` skill of the litigation-legal plugin (GitHub repository anthropics/claude-for-legal) settles this right after its role question by asking, "Which side do you mostly represent?"

He can answer plaintiff/claimant, defense/respondent, both, or varies by matter. The skill asks because the side shapes risk-calibration framing, demand-letter posture, discovery stance and the way chronologies are built. His answer feeds `/demand-draft`, `/demand-received`, `/subpoena-triage`, `/chronology` and `/claim-chart`. Plaintiff framing, which he chooses, treats demand letters as assertions and discovery as offensive. Defense framing treats them as received and responsive.